**I closed the window of the timer app I installed from a Claude artifact, and it's still sitting in my menu bar. Is that a bug?**

That's expected. In the Install as app beta, an installed artifact app that has a menu bar item on macOS, or a system tray icon on Windows, keeps running after you close its window. Stopping it takes a separate step:

- **macOS:** Quit the app from the Dock, or press Cmd+Q while it's the active app.
- **Windows:** Select "Exit" in its tray icon's menu.